`span.model_request_end` marks the completion of model inference in Claude Managed Agents, and it doubles as the cleanup signal for live previews. When a turn errors or is interrupted, the buffered `agent.message` that would normally replace the preview text may never arrive. `span.model_request_end` is still delivered in that case, so a client should close any unreconciled preview upon seeing it.